**`hookSpecificOutput.additionalContext` in Stop and SubagentStop hooks**

`hookSpecificOutput.additionalContext` is a field that Claude Code's Stop and SubagentStop hooks became able to return in version 2.1.163, released on June 4, 2026. Returning it gives Claude feedback and keeps the turn going. The change also meant that feedback delivered this way is not labeled a hook error.